# Worked example: one Enterprise Managed Auth token exchange

This trace follows a single sign-in through Enterprise Managed Auth, the Claude connector feature for Team and Enterprise plans that skips per-user OAuth consent. Three parties take part: Claude, the connector's authorization server and the connector's MCP server.

**Starting state.** The user is already signed in to Claude. The customer's workspace, which is its tenant in the connector developer's product, trusts one or more issuers of identity assertions (signed JWTs). In this example the workspace trusts a Claude-issued one, whose URL has this form:

```
https://identity.anthropic.com/issuers/<issuer-id>
```

Claude issues and signs assertions under this URL, which belongs to the customer's Claude organization. Every Claude organization has a different `<issuer-id>`, and the value isn't the organization's ID.

**The exchange.**

1. Claude sends `POST /token` to the authorization server, using the jwt-bearer grant and carrying the signed JWT assertion.
2. The authorization server confirms that `iss` names an issuer registered for this workspace. It fetches that issuer's keys and verifies the signature.
3. Next it validates `typ`, `aud`, `client_id`, `exp` and `jti`.
4. It returns an `access_token` to Claude.
5. Claude sends the tool call to the MCP server with the `access_token` as a Bearer token.
6. The MCP server returns the tool result.

**Variation.** Had the workspace trusted an identity provider-issued issuer instead, `iss` would hold the provider's issuer URL and the keys would come from that issuer. The token format and the exchange at the token endpoint are the same for both kinds.